For a home-renovation planner, the product brief asks Claude Opus 4.5 to read room photos plus a thick folder of contractor quotes, then return a written plan and a picture of the finished kitchen. Only part of that brief fits the model.

Claude Opus 4.5 accepts text and images as input and produces text only. The photos and quotes can go in and the written plan can come out, but the rendering of the kitchen cannot come from this model.

Two limits size the job. The context window is 200K tokens, roughly 150k words, which is the yardstick for the folder of quotes. Max output is 64K tokens, the limit on the synchronous Messages API, which caps the length of the plan.

A new build should weigh the model's status as well: Claude Opus 4.5 is deprecated, retires on January 22, 2027, and Claude Opus 5.6 is recommended instead.